**Q: Which TypeScript calls can point at my own store rather than the disk?**

Eleven functions in the TypeScript Claude Agent SDK accept a `sessionStore` option, whose value is your `SessionStore` adapter for mirroring transcripts to an external backend. When you provide it, they operate against the store instead of the local filesystem:

* Running the agent: `query()` and `startup()`
* Reading sessions: `listSessions()`, `getSessionInfo()`, and `getSessionMessages()`
* Changing sessions: `renameSession()`, `tagSession()`, `deleteSession()`, and `forkSession()`
* Subagents: `listSubagents()` and `getSubagentMessages()`

The switch happens only when the option is passed, so include `sessionStore` in each call that should reach your backend.